**Q: No routings or job history exported yet. What does quote-build do?**

It states the gap, part by part. The hours step of the `quote-build` skill in Anthropic's Claude for Manufacturing plugin looks for two kinds of plant records. Routings come from the `routings` tab of consolidated dataset v4, or from a routing file. Operation actuals come from the `operation_actuals` tab of dataset v4, or from an actuals file. These inputs feed the top two rungs of the skill's hours ladder, which ranks sources of machine hours best first. If routings are absent there is no rung 1, and if actuals are absent there is no rung 2. In either case the skill says so for each part affected.